Putting numbers on users' attitudes and preferences calls for a sample of 100+ and takes 1-2 weeks, according to the user-research skill in Anthropic's Design plugin. The method it assigns to this job is the survey. That sample is much larger than the 5-8 participants the same skill lists for user interviews and for usability testing.